**Shrinking a photo in Python before a Claude API request**

Image cost on the Claude API scales with resolution, so a Python application can save tokens by reducing an image before encoding it. Anthropic's cost optimization cookbook treats 1280×720 as a safe default, one that caps every image at about 1,200 tokens. Its 2048x1536 claim photo came out at 960x720 after two lines of Pillow code, where `photo` is an image already opened with `Image.open`:

```python
thumb = photo.copy()
thumb.thumbnail((1280, 720))
```

The step that does the resizing is Pillow's `thumbnail` method.